"404, skipped" is all that a podcast network's nightly job logs when it can't label a claude.ai project with its show code. The producers reading the log want a hint about why, so the developer is writing help text.

The job calls the Admin API project tag endpoints, a beta for eligible Claude Enterprise organizations that reads and sets cost-reporting labels on projects. Four kinds of project are documented as answering with `404`:

1. Projects protected with trusted devices
2. Deleted projects
3. Projects that belong to other organizations
4. Projects that claude.ai creates for a feature of its own

The list isn't exhaustive, and other projects can return `404` too. The help text should therefore present these four as possible reasons and leave room for a different cause. Archiving doesn't belong in the text, because an archived project's tags can be read and set normally.